A farm-supply cooperative keeps all of its encryption keys in one shared AWS account, separate from the account where its crop-advice app runs on Claude Platform on AWS. The app's developer wants a workspace encrypted with a key the cooperative controls and assumes the new key belongs with the others.

The feature is customer-managed encryption keys (CMEK), and the shared account is the wrong home. The AWS KMS key goes in the AWS account that hosts the Claude organization, and in the same region as the workspace it will protect. The developer therefore signs in to the hosting account, where she needs `kms:CreateKey` and `kms:PutKeyPolicy`. In the AWS KMS console she switches to the workspace's region before clicking **Create key**. With the AWS CLI, she passes that region as `--region` to `aws kms create-key`.